**Step 1 of skill-creator's evaluation process**

Step 1 of the evaluation process in the skill-creator skill (anthropics/claude-plugins-official) has Claude spawn two subagents for each test case in the same turn: one runs with the skill, and one is the baseline used for comparison. Baselines are not left for later, so that everything finishes around the same time. The with-skill run receives this prompt:

```
Execute this task:
- Skill path: <path-to-skill>
- Task: <eval prompt>
- Input files: <eval files if any, or "none">
- Save outputs to: <workspace>/iteration-<N>/eval-<ID>/with_skill/outputs/
- Outputs to save: <what the user cares about — e.g., "the .docx file", "the final CSV">
```